On the day a brewery chain signs up for an inventory-forecasting assistant, its IT lead sends over a bucket name and asks for the storage to be wired up before anything else. The vendor's developer hasn't yet entered the brewery as a customer on Claude Platform.

The storage has to wait. A customer's own bucket for Enterprise Frontier Safeguards (EFS) has two prerequisites that concern the customer: the vendor has onboarded them, and Anthropic has approved their user profile. A profile that exists but isn't yet approved doesn't meet the requirement.

The order matters because the user profile has to be set when the bucket is connected and can't be added later, and a bucket without one can receive other customers' data. The developer onboards the brewery, waits for Anthropic's approval, and then connects the bucket with that profile selected.